Each click of "Summarize this inspection" in a construction-site reporting app runs the same C# code: define the assistant's prompt, model and tools, create it, then start the job. After a month the team has piles of identical agents and no clear record of which definition is current.

Claude Managed Agents (beta) treats an agent as a persistent object. It is created once and referenced by ID from then on, so creation has no place in the per-click path. The recommended arrangement is to describe agents and environments in version-controlled files and sync them with the CLI command `ant apply`.

If the team must create them from C#, the calls to `client.Beta.Agents.Create` and `client.Beta.Environments.Create` go in setup code, and the returned IDs are stored. The click handler then only calls `client.Beta.Sessions.Create`, passing the stored IDs as `Agent` and `EnvironmentID`.